**Q: My Claude Code `mcp_server_connection` events have no `server_name` and no error message. Broken exporter?**

The exporter is fine. Those fields need `OTEL_LOG_TOOL_DETAILS=1`. With it set, this OpenTelemetry event records each MCP server connect, disconnect, and connection failure with `server_name`, `transport_type`, `server_scope`, and error detail.

Without the variable, Claude Code omits `server_name` and the error message. The event still keeps `is_plugin`, `plugin_id_hash`, and `plugin.name`, so servers supplied by a plugin remain distinguishable even without detailed logging. In that mode, `plugin.name` is redacted to the literal `"third-party"` for any plugin that isn't from Anthropic.